**Q: The Ruby LSP plugin for Claude Code only handles plain .rb files, right? My project also has rake tasks and ERB files.**

No, its coverage is wider than that. The Ruby LSP plugin, which integrates the Ruby Language Server into Claude Code, supports five file extensions:

- `.rb`
- `.rake`
- `.gemspec`
- `.ru`
- `.erb`

Your `.rake` and `.erb` files are therefore both on the supported list, alongside ordinary `.rb` source. According to the plugin's Claude marketplace listing, it supports these file types with features like go-to-definition, hover documentation, code completion, signature help and diagnostics.